A sports-analytics site has an agent write a match report as its final action. The pipeline grabs the outputs and removes the job the moment the agent stops, and now and then the report is missing for good.

This is a timing issue. In Claude Managed Agents (beta), an output file written at the end of the last turn can take a few seconds after the session goes `idle` (waiting for input) to appear in the session's file list. Files a session produced are scoped to it and are permanently deleted with its filesystem, so deleting too early loses the report.

A safe sequence is:

1. Wait for the session to become `idle`.
2. Check that the expected files appear in the session's file list, and check again shortly if the report is absent.
3. Download everything worth keeping.
4. Delete the session, in Python with `client.beta.sessions.delete(session.id)`.